The "(Anthropic managed)" label in Claude Models on Google Cloud (Anthropic managed) lines up with who processes the data: Anthropic is the data processor. The data retention policy on this offering is the same one that governs the first-party Claude API at `api.anthropic.com`. This does not extend to Claude Models on Google Cloud (Google managed), where the cloud provider holds the processor role.